The funding-digest skill, part of the partner-built S&P Global plugin in the anthropics/financial-services GitHub repository, enforces strict color rules on its one-page deal flow slide. Company logos are the only full-color elements and appear as-is. Capital IQ deal links use muted blue (`2B5797`), the only non-monochrome text color apart from semantic red and green. Backgrounds, accent bars, decorative shapes and section dividers never get color. Apart from logos and links, the slide should look correct on a black-and-white printer. For unclear cases the rule is "When in doubt, leave it gray."